**`client.beta.environments`** in the Anthropic TypeScript SDK provides beta methods for environments. `create` (POST /v1/environments), `retrieve` (GET /v1/environments/{environment_id}) and `update` (POST /v1/environments/{environment_id}) each return a `BetaEnvironment`. `list` calls GET /v1/environments and returns `BetaEnvironmentsPageCursor`. Both `retrieve` and `update` expect the environment ID first, ahead of the parameters object written as `{ ...params }`.

```ts
client.beta.environments.create({ ...params })
client.beta.environments.retrieve(environmentID, { ...params })
client.beta.environments.update(environmentID, { ...params })
client.beta.environments.list({ ...params })
```